# How to build and start cma-dispatcher for the first time

These steps bring up `cma-dispatcher`, the Go program that polls a Claude Managed Agents (CMA) environment's work queue and gives each session a Kubernetes sandbox pod.

**1. Build and test.** From the root of the anthropic-cli repository:

```sh
cd sandboxes
go build -o bin/cma-dispatcher ./dispatcher/cmd/cma-dispatcher
go test ./...
```

**2. Confirm the binary.** Run `bin/cma-dispatcher -version`. It prints the version and exits before configuration is loaded, so no environment key or cluster is needed yet.

**3. Provide the three required variables.** `ANTHROPIC_ENVIRONMENT_KEY`, `ANTHROPIC_ENVIRONMENT_ID` and `ANTHROPIC_BASE_URL` have no flag equivalents. The base URL is `https://api.anthropic.com` or a custom API base URL. Configuration comes from the environment, supplied as one Kubernetes Secret, plus flags. Each configuration flag takes its default from the `CMA_DISPATCHER_*` variable of the same name, so `-listen` defaults to `CMA_DISPATCHER_LISTEN`.

**4. Put the serving certificate in place.** The dispatcher listens over HTTPS on `:8443` unless `-listen` says otherwise. It reads `/etc/cma-dispatcher/tls/tls.crt` and `/etc/cma-dispatcher/tls/tls.key` by default, and `-tls-cert-file` and `-tls-key-file` point it elsewhere. Logs are `text` by default, and `-log-format` also accepts `json`.

**5. Check the install.** `cma-dispatcher preflight` runs the install checks with your own kubeconfig. On problems it exits non-zero and gives one sentence per failure.

**6. Start the loop.** Run `cma-dispatcher serve`, or `cma-dispatcher` with no subcommand, which does the same. Its first log line carries the version from step 2. At startup, `work/stats` must succeed for `ANTHROPIC_ENVIRONMENT_ID` at `ANTHROPIC_BASE_URL`, or the process exits non-zero. It never retries against a different host.